**Q: How do we prove people actually use our Beta MCP extension when we want it to move up?**

Keep a public record while it is in Beta. SEP-3392, the Model Context Protocol's Extension Lifecycle process created 2026-09-25, says Extension Maintainers SHOULD maintain a public list of known implementations along with the feedback those implementations have provided. That list is the evidence for the next stage. For the move to Stable, the second Extensions Track SEP MUST show through the known-implementations list that the extension has been in real use, so it pays to add each implementation and its feedback as you learn of it.